Halfway through registering an app so that staff can reach mail and files from Claude, a desktop support lead faces several platform cards. His fleet includes Macs, so the iOS/macOS card looks like the obvious choice.

It is the wrong one for the Microsoft 365 connector for Claude Desktop in Claude for Government. On the Microsoft Entra app's **Authentication** page, three redirect URIs, the addresses Entra sends its sign-in response to, all go under **Mobile and desktop applications**. That is the Windows, UWP, and Console card, not the iOS/macOS card and not **Web**.

```text
http://localhost
ms-appx-web://Microsoft.AAD.BrokerPlugin/APPLICATION_CLIENT_ID
msauth.com.anthropic.claudefordesktop://auth
```

He replaces `APPLICATION_CLIENT_ID` in the second line with the **Application (client) ID** from the app's Overview page and enters the other two as shown.